**A third place for Claude to browse**

A travel blogger on the Max plan hears a friend say that Claude browses for her somewhere other than the desktop app's side panel or Chrome. He knows only those two and wonders what he's overlooked.

His friend may be describing the cloud browser, which is in beta. People on Pro, Max, and Ultra plans may have it in Claude, so he may have it too, but his plan doesn't guarantee it. It's an addition to the other two options: the built-in browser, which comes with Claude Desktop and opens beside the conversation, and Claude in Chrome, an extension that lets Claude work in a person's own Chrome browser.

To learn how it works, he can read [Use the cloud browser in Claude](https://support.claude.com/en/articles/18442783).